**I keep my clips in MegaScenes and spotted something called HD Video Upscaler in the Claude marketplace. What does it do, and where does the finished video end up?**

HD Video Upscaler is a plugin listed in the Claude marketplace at claude.com/marketplace/plugins/hd-video-upscaler. It takes a video from your MegaScenes library and upscales it, meaning it produces a higher-resolution version of that video. The result is then saved back to the same MegaScenes library, so the library is both where the input comes from and where the output goes. According to the listing, the work is done by Topaz or SeedVR2 upscalers.